The k12-check-for-understanding skill (anthropics/k12-teacher-skills) narrows the student errors returned by `find_misconceptions_for_standard` in the Learning Commons Knowledge Graph. Claude is to prioritize the 3–5 errors most relevant to the confirmed learning component, the specific target chosen within the standard, rather than to the standard as a whole. Each is recorded as a prerequisite gap or an on-grade confusion. If fewer than three are relevant, Claude fills the remaining slots from its own knowledge but must never manufacture a documented error.